A developer building a recipe chatbot shows users the size of a prompt before sending it. The app's IAM role can generate replies, but the call that measures the prompt is denied.

Claude Platform on AWS controls access with AWS IAM, and every API route maps to an action in the `aws-external-anthropic` namespace. Generating a reply and counting tokens are authorized separately, even though their paths share a prefix:

| Route | IAM action |
| --- | --- |
| `POST /v1/messages` | `aws-external-anthropic:CreateInference` |
| `POST /v1/messages/count_tokens` | `aws-external-anthropic:CountTokens` |

The chatbot's role holds `CreateInference` only, so the fix is to add `CountTokens` to its policy. CloudTrail classifies both actions as Data events, the category for high-volume, data-plane operations.